An engineer at a freight brokerage has a Claude-based tool that extracts shipment details from carrier emails. Asked to budget a 500-email quality test, he starts exporting three months of production logs to work out an average spend per email.

For an eval of a Claude application, where each test input is run through the app and its output graded, historical logs are the wrong basis for a cost estimate. The basis should be a pilot, a small run of the eval itself. The procedure has three steps:

1. Run the pilot through the eval runner, once the person responsible has approved the paid calls.
2. Read `usage`, the token counts from the Claude API calls in that pilot.
3. Multiply up to the full set.

With a ten-email pilot, he multiplies the measured cost by fifty to estimate the 500-email run, and drops the log export.